**My organization's Claude Code settings have a permissive `crossSessionInbound` value. I'd like fewer messages coming through in one project. Am I stuck with their value?**

No. `crossSessionInbound` is among the few keys where a stricter choice can beat managed settings, the ones your organization deploys. Set it to `hold` or `refuse` in the project local file, `.claude/settings.local.json`, which applies only to you in that project:

```json
{
  "crossSessionInbound": "hold"
}
```

Claude Code honors either value from that file over a value that lets more messages through, whether the looser value comes from a managed source, the `--settings` flag, or your user settings. The exception is tied to the project local file, so put the key there.